The settings page of an architecture-spec checker shows a green "paying from your own account" badge. One firm withdrew weeks ago, yet the badge is still green because the code waits for a notice that never arrives.

The product uses Linked billing, a beta feature of Claude Platform OAuth on the Claude API. Each customer has a connection tying their Claude organization to their user profile, the developer's record for that customer. A connection usually ends in one of three ways, though less common ones exist:

- The customer unlinks the app.
- An Admin of the developer's organization unlinks the customer in the Claude Console.
- The developer's back end ends it through the API.

Anthropic sends the developer no notice when a customer unlinks. The product therefore has to check whether customers are still linked and update the badge from that result.